Twice an hour, a scheduled job at a ski resort asks Claude to draft a slope update, attaching the same lengthy trail guide. The guide is marked for reuse, but the stored copy is gone by the next run, and the developer considered firing dummy requests in between.

Prompt caching in the Claude API has a direct setting for this. A cache entry's default TTL (time-to-live) is 5 minutes, shorter than the 30-minute gap. Adding `"ttl": "1h"` to the content block's `cache_control` keeps the entry for 1 hour. In the Python SDK:

```python
import anthropic

client = anthropic.Anthropic()
response = client.messages.create(
    model="claude-opus-5-6",
    max_tokens=16000,
    system=[{
        "type": "text",
        "text": trail_guide,
        "cache_control": {"type": "ephemeral", "ttl": "1h"}
    }],
    messages=[{"role": "user", "content": latest_conditions}]
)
```

The longer TTL does not relax prefix matching: editing any byte of the trail guide still invalidates everything after it.